To find out which city a traveler means, a luggage-packing advisor scans chat messages with a regular expression and a list of place names. It misses phrasing such as "heading to the French capital," and the list keeps growing.

With tool use in the Claude Messages API, the developer declares the argument and Claude provides the value. The declaration is the tool's `input_schema`. For a `get_weather` tool it names one string property and marks it as required:

```json
"input_schema": {
  "type": "object",
  "properties": {
    "location": {"type": "string", "description": "City name"}
  },
  "required": ["location"]
}
```

When Claude calls the tool, its `tool_use` block holds an `input` object with the values, for example `{"location": "Paris"}`. The advisor's code reads `location` from that object and passes it to the forecast function.